How you get the newest signed state of your organization's Access Transparency log depends on whether you have verified the log before. With a tree size stored from an earlier run, ask the Compliance API for a proof starting at that size; the current checkpoint arrives in the same response as the proof. This request is the consistency proof, and every run after the first uses it. On the very first run nothing has been saved, so the verifier reads the checkpoint endpoint directly. The transparency log is in beta.